For tables and figures, the clinical-trial-forecast report style guide in Anthropic's life-sciences repository sets a few firm rules. Three or more comparable numbers go into a table. Under each table sits a short paragraph saying what each row contributes and why it carries the weight it does. A table wider than about 7 columns is divided into two stacked tables so that it fits a page. Each figure caption says in one sentence what to take from the figure, and a figure with no takeaway is dropped.